**Q: I launch Claude Code with `--worktree` from `packages/api/`. My `sparsePaths` there works fine, but the hooks in that package's settings don't apply. Why only one of them?**

The two are read at different moments. Claude Code picks up `sparsePaths` and `symlinkDirectories`, both under the `worktree` key, from your starting directory before the git worktree is created, so the values in `packages/api/` take effect.

Once the worktree exists, the session's working directory becomes the worktree root, not the subdirectory you launched from. Project settings then load from the worktree root's `.claude/settings.json`, which is the checked-out copy of the repository root's file. Move hooks, permission rules, and anything else you need inside worktrees into the repository root's `.claude/settings.json`, and keep `.claude` in `sparsePaths` so that file is checked out.